**Q: My manager wants a one-line summary: a length cap in our Claude API prompt lowered spend. Anything else that belongs in that line?**

Yes, the change in median reply length. A brevity cap, an instruction limiting how long answers may be, saves money precisely by making replies shorter. That makes it a reply-quality tradeoff rather than a free win, and whoever owns the product should see both sides before accepting it. Compare the median reply length before and after the cap on the same eval, then put that figure next to the cost saving. Reporting the saving alone hides the fact that users now receive shorter answers, which is the mechanism behind the lower bill.